**Q: In Anthropic's Code Review Plugin, I assumed the 0-100 score was a yes/no check where 50 means "coin flip on whether it's real". Is that how it reads?**

No, 50 means moderately confident that the issue is real but minor. The `/code-review` command scores each issue it finds in a pull request from 0 to 100 for confidence, with five described levels:

- **0**: not confident, a false positive
- **25**: somewhat confident, might be real
- **50**: moderately confident, real but minor
- **75**: highly confident, real and important
- **100**: absolutely certain, definitely real

The level for an issue that might or might not be real is 25. Issues scoring below 80 are filtered out of the review.